# Threat model: four ways a page can reach your browser agent

This analysis covers Claude's browser use tool (`browser_toolset_20260801` on the Messages API). The executor is your code that runs each member tool call in your browser.

## Threat 1: instructions the page doesn't display

A site hides text in its markup. **Control:** build page reads from the accessibility tree or visible text. Raw DOM source would deliver the hidden text to Claude.

## Threat 2: instructions in metadata

A tab title or download detail carries manipulative wording. **Control:** treat what you report in a `browser_state` block as untrusted. That covers tab titles and URLs, plus each download's `url`, `path`, and `error`.

## Threat 3: a dangerous destination

Page text urges Claude to open a `data:` or `file:` URL. **Control:** give the `navigate` handler a fixed sequence. Let `"back"`, `"forward"`, and `"reload"` pass as history keywords, read a scheme-less URL as `https://`, parse the result, and answer anything other than `http` or `https` with an error result. A URL parser should make the scheme decision, never a string prefix.

## Threat 4: capabilities the task never needed

Page text asks Claude to run a script or upload a file. **Control:** of the 31 declared members, `javascript_exec`, `file_upload`, `read_console`, and `read_network` are off by default and appear only once enabled. Keep `javascript_exec` and `file_upload` disabled unless required. Also confirm which tab a call affects: `input` holds exactly the member's listed parameters, and an optional `tab_id` falls back to the active tab.

## Anthropic's added layer

Classifiers scan browser output for potential prompt injections. When they find one, they steer the model (any supported one, such as `claude-opus-5-5`) to verify that the instruction came from you before acting. The layer doesn't fit every use case, for example one without a human in the loop, and support (https://support.claude.com/en/) handles opt-outs. The controls above stay important with it in place.